**Build log: a changelog reader on Claude Platform on AWS**

*Monday.* The service takes the URL of a library's changelog and has Claude list the breaking changes. Reading the page is a job for the web fetch tool, which retrieves full webpages and PDFs. Claude Platform on AWS offers it on every model through the Messages API and through Managed Agents, just as the Claude API does, so the platform left both routes open. I picked the Messages API because I want `max_uses` and `citations`, which Managed Agents does not provide for web fetch.

*Tuesday.* The fetched changelog comes back to us inside the API response, in a `web_fetch_tool_result` block, so I can compare Claude's list with the page text. The website side is separate. A publisher might retain the fetched URL and request metadata, and its own policies govern that.

*Wednesday.* I tried `web_fetch_20260209` with `claude-opus-5-6` for dynamic filtering, where Claude runs code to cut a page down to the relevant parts before it enters the context window. The feature needs a Claude 4.6 or later model or Claude Mythos Preview. I also wanted an unfiltered run for comparison, which takes one extra property:

```json
{
  "type": "web_fetch_20260209",
  "name": "web_fetch",
  "max_uses": 5,
  "citations": {"enabled": true},
  "allowed_callers": ["direct"]
}
```

*Thursday.* One note for the README: that property also bears on data handling. Web fetch is eligible for zero data retention (ZDR), with restrictions for Covered Models, but `web_fetch_20260209` and later versions are excluded by default from Legacy ZDR and EFS ZDR. Dynamic filtering causes the exclusion, and `"allowed_callers": ["direct"]` is the switch that turns filtering off.